# How to set up 1Password for Claude on your Mac

1Password for Claude lets Claude sign in to sites during browser tasks with logins you keep in 1Password. Setup has three stages.

## 1. Check that you are eligible

The integration is in beta. On the Claude side, you need a paid plan (Pro, Max, Ultra, Team, or Enterprise) and Claude Desktop on macOS. On the 1Password side, individual, family, and business plans all qualify. Team and Enterprise plans have it off by default, so on those plans an Owner must enable the integration for your organization as well.

## 2. Gather the requirements

You need all six of these:

- A Mac
- Claude Desktop
- Claude in Chrome
- A 1Password account on an individual, family, or business plan
- The 1Password desktop app
- The 1Password browser extension

The 1Password desktop app and the 1Password browser extension are separate items, and both are required.

## 3. Connect 1Password

With everything in place, start the connection from any of three places:

- **The banner.** Claude Desktop shows one when it detects 1Password.
- **The in-chat prompt.** It appears when a task needs a login.
- **Settings.** In Claude Desktop, open **Settings > Connectors** (under **Customize**) and click "Connect" next to 1Password.

The banner and the prompt come to you when their conditions are met. The **Connectors** route is the one you navigate to yourself, which suits setting things up before you give Claude a task that involves signing in.